**Avoiding client timeouts while Claude thinks**

A streaming client that measures progress only by visible text risks timing out during thinking. The safeguard is to treat each `thinking_delta` event as activity, even when its `thinking` string is empty. This matters where the Claude Messages API delivers a block's summary only once that block's thinking has finished, and where a block might get no summary at all. The models with this behavior are Claude Opus 5.6 and Claude Sonnet 5.6.